Kenji, an engineering student, decides case by case whether to use a chatbot, usually late at night with a deadline close. Some days he checks every line it produces, and other days he accepts whatever comes back. He wants his own written rules so the decision stops depending on how tired he is.

The Claude Academy course AI Fluency for students teaches learners to write a personal AI collaboration policy, which is the kind of document Kenji has in mind. The course also stresses being "the human in the loop." It uses that phrase to mean keeping your agency, judgment, and responsibility while you work with AI systems. Kenji would find this theme in the concluding part of the course, where learners develop personal commitments for responsible AI collaboration and for maintaining agency.